The Share button in Claude Docs is how variance commentary reaches its reviewer. Click it after the figures in the draft match the budget-vs-actuals export, and grant edit access to the person reviewing, for example the controller. That reviewer then has two ways to change the text. They can rewrite a line themselves, or they can write a comment for Claude and check **Send to Claude**.